**zoom-docs.md in the Zoom plugin**

`zoom-docs.md` is a reference file in the rest-api skill of the Zoom plugin, a Claude plugin for planning, building and debugging Zoom integrations. It sits in Anthropic's knowledge-work-plugins GitHub repository at this path:

```
partner-built/zoom-plugin/skills/rest-api/references/zoom-docs.md
```

The file describes itself as the authoritative endpoint inventory for Zoom Docs. Its contents mirror the official Zoom API Hub OpenAPI document for that product area, published at https://developers.zoom.us/api-hub/zoom-docs/methods/endpoints.json.